Note which profile carries the asterisk before you take on organization-wide rights in the `ant` CLI for the Claude API. That mark shows the active profile, the stored sign-in that commands use when they name none. An admin sign-in replaces it with `admin` for your other shells as well, where clients using the active profile can run as an admin until you switch back. The setup belongs in a shell reserved for administration, and it opens with `ant profile list`:

```bash
ant profile list
unset ANTHROPIC_API_KEY
ant auth login --profile admin --admin
export ANTHROPIC_AUTH_TOKEN=$(ant auth print-credentials \
  --profile admin --access-token)
```